Priya maintains an internal catalog of the add-ons that her Claude Enterprise organization uses. Every week she copied details of each one into a spreadsheet by hand, and she wanted a script that fetches the record of a single release instead.

The Claude API has an endpoint for this job, Get Plugin Version, in the Plugins API. A `GET` request to `/v1/organizations/plugins/{plugin_id}/versions/{version}` retrieves one version of a Plugin by that version's ID, or the Plugin's newest version, and the reply is a `PluginVersion` object. Her script can ask for an exact release when it needs history, or the most recent one when it refreshes the catalog. The Plugins API serves Claude Enterprise organizations only, not Claude Platform (Claude Console) organizations or those with HIPAA readiness enabled.